**Finding an organization's move to prepaid API billing**

An organization's upgrade of its API billing to the prepaid plan leaves an entry in the Claude Compliance API. That entry also preserves the earlier arrangement: the billing type in place before the change, for example "api_evaluation", is stored in `previous_billing_type`. To locate the upgrade among the results of `GET /v1/compliance/activities`, filter on the type `platform_billing_upgraded_to_prepaid`.

```
GET /v1/compliance/activities?activity_types[]=platform_billing_upgraded_to_prepaid
```